**Q: Once Claude Tag is installed it reads everything in our Slack, private channels included, doesn't it?**

It doesn't. Claude Tag (beta), which brings Claude into Slack as a teammate, does not read all of Slack. According to Anthropic, it sees only what a workspace member sees. That means it can read the workspace's public channels and search them by keyword, so public content is within its view. Private channels are different: Claude Tag has no access to a private channel unless it has been invited to it. Anthropic's September 14, 2026 article on healthcare organizations listed this among the ways teams can keep Claude Tag away from channels holding protected health information (PHI).